You fixed the connection problem, sent another message, and the agent in your self-hosted Claude Managed Agents session still lacks its MCP tools. The server retries most failed MCP connections on each turn, but certain failures it never tries again. Start a new session in that case. When the original failure was a `401` error, attach a vault containing the MCP server's credential to the session that you create.